**Owner actions that unblock a Compliance API project delete**

The owner is the one who acts when a thread connected to their computer blocks deletion of a project in the new projects experience. Any one of three actions will do: disconnecting the computer from the thread in Claude, resolving the thread, or deleting it. The integration then repeats `DELETE /v1/compliance/apps/projects/{project_id}`, which had returned 409 from the Claude Compliance API. An alternative that is usually available is for the owner to delete the project in Claude, and some sessions can survive that too. Should both fail, give the `request-id` header to your Anthropic representative.